Priya runs operations for a small architecture firm. At her desk she hands Claude multi-step jobs, but she spends half the week at building sites with only a phone or a borrowed laptop browser, and she wonders whether the same kind of work is within reach there.

The feature she uses is Cowork, a workspace in Claude. It is available in the Claude Desktop app, which is where she works from the office. Cowork also reaches web and mobile through remote sessions. Priya should check whether remote sessions are available for her plan before she counts on them for site days. If they are, she can open Cowork in a browser or on her phone; otherwise the Claude Desktop app remains her way into Cowork.